Sofia, a mobile team lead, let her coding assistant draft its own project notes automatically. The result looks tidy, and she is tempted to call the job done. Then she notices it says nothing about how her team actually hands work from development to release.

That gap is expected. The notes came from Claude Code's `/init` command, which analyzes a project and generates a CLAUDE.md, the file that supplies Claude with project context. Anthropic's November 2025 guide says to think of `/init` "as a starting point, not a finished product." The generated file captures obvious patterns but may miss nuances specific to a team's workflow.

The guide's advice is to review what Claude produces and refine it based on the team's actual practices. Sofia keeps the detected build and test instructions that are correct and writes in the release habits herself.